An ID in the Claude Tag API exists only for Slack channels and workspaces that are already set up for Claude Tag. Attaching a Bundle, a named set of access for Claude, never performs that setup for a channel. A channel or workspace that is set up is therefore a prerequisite for attaching. The API is in beta and serves Claude Enterprise organizations only.